After delegating a few big research jobs, a nonprofit fundraiser notices that she is approaching her plan's usage limit much sooner than she did when she only asked Claude questions. She wants to know why.

This is expected with Claude Cowork. Agentic tasks, where Claude carries out multi-step work on its own, consume more capacity than regular chat. To complete complex work, Claude coordinates multiple sub-agents, which are specialized agents that handle specific tasks end-to-end, along with tool calls to the services it connects to. All of that activity goes into a single request from her.

Anthropic notes on the Pro plan that Cowork consumes limits faster than Chat and suggests considering an upgrade for heavy usage. Max and Ultra are the plans it positions for longer tasks and all-day handoffs.